**Pocket reference: Claude Tag with Anthropic's Terraform provider**

**Scope.** Claude Tag covers Claude's settings in Slack. The Terraform resources call the Claude Tag API, which is in beta and restricted to Claude Enterprise organizations.

**Credentials and provider**

| Item | Value |
|---|---|
| Key type | Enterprise Admin API key |
| Where the provider finds it | `ANTHROPIC_API_KEY` environment variable |
| Required scope | `read:claude_tag` |
| Extra scope for applying changes | `write:claude_tag` |
| Provider block argument | `organization_id`, set to the Claude Enterprise organization's ID |

The Claude Tag API prerequisites must be met too, and the provider must be installed.

**Enable Claude wherever a channel has no value of its own**

```hcl
data "anthropic_beta_claude_tag_slack_workspace" "main" {
  find_one_by = {
    slack_workspace_id = "T01ABCD2EFG"
  }
}

resource "anthropic_beta_claude_tag_slack_workspace" "main" {
  id = data.anthropic_beta_claude_tag_slack_workspace.main.id

  settings = {
    enabled = true
  }
}
```

Two checks come first. In a newly connected workspace, look at the Claude Tag spend limit. Also list every stored workspace setting that matters, because the first apply clears unlisted ones for good.

**Adopt an existing channel without losing its settings**

1. Write an `import` block with the channel's `slch_` ID in place of a resource block.
2. Run `terraform plan -generate-config-out=channel.tf`. Terraform fills `channel.tf` with a resource block that holds the stored settings.
3. Read through the generated settings.
4. Run `terraform apply`.
5. Delete the `import` block if you like, now that the apply has run.

The same procedure adopts a workspace, using a workspace resource address and its `slws_` ID.